**Q: `anthropic_federation_rule_workspace` destroyed cleanly, yet the rule is still enabled in that workspace. What did I miss?**

Look at the federation rule's `applies_to_all_workspaces` setting. In the Anthropic Terraform provider, `terraform destroy` on `anthropic_federation_rule_workspace` normally disables the rule in that one workspace. A rule with `applies_to_all_workspaces` set to `true` is the exception: it stays enabled there after the destroy. A successful run therefore doesn't show that the rule is off in that workspace. Note that this resource differs from `anthropic_federation_rule`, whose destroy archives the rule itself permanently.